**What the Claude API reports about an organization's rate limits**

The Claude API exposes an organization's Messages API rate limits through the List Organization Rate Limits endpoint, `GET /v1/organizations/rate_limits`. Its unit of reporting is the *rate-limit group*. A group is either a family of models or a category of API surface, the Message Batches API and the web search tool being two examples. Each group yields one entry, which carries all the limiter values that apply to it.

The response has two top-level fields. `data` is an array of `OrganizationRateLimit` entries, one per group, and `next_page` is the pagination cursor. Every entry has five fields: `type`, whose value is always `rate_limit`, then `id`, `group`, `limits` and `models`.

The entry's own `type` therefore distinguishes nothing. To learn what an entry governs, read `group.type`, which takes one of six values:

| `group.type` | What the limits cover |
|---|---|
| `model_group` | A family of models |
| `batch` | The Message Batches API |
| `token_count` | The Token Count API |
| `files` | The Files API |
| `skills` | The Skills API |
| `web_search` | The Messages API web search tool |

The numbers themselves are in `limits`, an array of small objects with two fields each. There, `type` names the kind of limiter, such as `requests_per_minute` or `input_tokens_per_minute_cache_aware`, and `value` is the number configured for that limiter. An entry thus has three fields called `type` at three levels: the entry's constant `rate_limit`, the group's category in `group.type`, and the limiter's kind inside each `limits` item.